**Questions and answers on `/pdf-viewer:annotate`**

*What is this command, and where does it come from?*
It is part of the PDF Viewer plugin, published in Anthropic's GitHub repository anthropics/knowledge-work-plugins. Its purpose is collaborative PDF annotation. Claude works through the document section by section, proposing and applying annotations, and before it continues the user reviews each batch in the live viewer.

*What does the user pass to it?*
A path or URL to the PDF. The argument hint is `[path-or-url]`.

*Must Claude always propose its markup first?*
No. The command has a manual mode for explicit instructions such as "highlight paragraph 3" or "stamp CONFIDENTIAL on every page". In that case Claude is told to skip the proposal and execute directly, though it must still confirm with a screenshot.

*How can text be marked?*
Four text markup types are listed: `highlight_text`, highlight, underline and strikethrough. The preferred one is `highlight_text`, which auto-finds the text.

*Can a remark be left on the document?*
Yes, in two forms. The note type is a sticky note, and the freetext type is visible on the page.

*Which shapes can be drawn?*
The command lists three: rectangle, circle and line.